For a science museum's outreach tool, a developer needs a five-slide deck on renewable energy and wants one working Python call to start from.

Anthropic's pre-built PowerPoint Agent Skill, which gives Claude expertise in creating and editing presentations, does this through the Claude Messages API. With `client` as the Python SDK client, the full request is:

```python
response = client.messages.create(
    model="claude-opus-5-6",
    max_tokens=16000,
    container={
        "skills": [{"type": "anthropic", "skill_id": "pptx", "version": "latest"}]
    },
    messages=[
        {
            "role": "user",
            "content": "Create a presentation about renewable energy with 5 slides",
        }
    ],
    tools=[{"type": "code_execution_20260521", "name": "code_execution"}],
)
```

Here `container` makes the latest Anthropic-managed `pptx` Skill available, and `tools` turns on code execution, which every Skill needs. The user message describes the deck in ordinary language. The result is saved as a file, and the response carries its file ID for download through the Files API.